The data side of Rafael's project is done: his copy of the email-agent demo (anthropics/claude-agent-sdk-demos) holds a list of RSVP names and a count for a conference dinner. Now he wants a card on screen that shows them, and he wonders how the data reaches his view code.

In the demo's UI State and Components System, a custom React component lives in `client/components/custom/`, imports the `ComponentProps` type from `'./ComponentRegistry'`, and receives two props. `state` is the current UI state data, and `onAction` triggers an action from the component.

```typescript
// client/components/custom/MyComponent.tsx
import React from 'react';
import type { ComponentProps } from './ComponentRegistry';

interface MyState {
  items: Array<{ id: string; name: string }>;
  count: number;
}

export const MyComponent: React.FC<ComponentProps<MyState>> = ({ state, onAction }) => {
  return (
    <div className="bg-white rounded-lg border p-4">
      <div>Count: {state.count}</div>
      <div>
        {state.items.map(item => (
          <div key={item.id}>{item.name}</div>
        ))}
      </div>
    </div>
  );
};
```

Rafael's guest names render from `state.items` and the headcount from `state.count`.